**I'm planning two links for one Google Cloud project, one for the Anthropic-managed Claude models and one for the Google-managed ones. Which should go first?**

There's no order to choose, because you need only one link. Claude Models on Google Cloud exists in two variants, Anthropic managed and Google managed, and a single linked Google Cloud project covers both. What you link is the project: you prove to Anthropic that you administer it, and programs your organization is approved for can then apply there.

Timing matters in one situation. If you set up Claude Models on Google Cloud (Anthropic managed) after the project is linked, a refresh in Anthropic's Verification Portal verifies the project again and links its new Claude Platform organization to yours. You can't undo that link yourself.